"What happens if we shrink?" asks the controller of an online retailer. His engineers may retire a large system next quarter, and he does not want to be left paying for discounted computing capacity that nobody uses.

Archera's answer applies to its Guaranteed Commitments, which it describes as standard cloud commitments that Archera stands behind, with terms as short as 30 days instead of a 1- or 3-year lock-in. If the customer's usage changes, Archera says it does one of two things: it rebates what the customer doesn't use, or it releases the customer from the commitment entirely.

This promise is made for Guaranteed Commitments, the product on which Archera charges a premium. With the Archera connector in the Claude marketplace, the controller can view premiums and rebates alongside daily savings and costs over any range.